Defective parts have shipped, and a contracts coordinator has to know by when the buyer must be told. In the claude-for-manufacturing plugin, the quality register record keeps that deadline in `escape_clock`, a timestamp with zone that holds the `notification_deadline` from the nonconformance report (NCR):

```yaml
escape_clock: 2026-08-14T09:20:00-04:00
escape_clock_unknown: false
```

An empty clock has two possible meanings. `escape_clock` is null when there is no escape, and it is also null when the contractual window is unknown. The required boolean `escape_clock_unknown` separates the cases: it is true when parts reached a customer and no window could be computed. A coordinator who finds a null clock should read that second field before concluding that no notification applies. `ncr-writeup` writes both fields.